While connecting a hotel booking assistant to the Claude API, a developer registers the company's identity provider by pasting in an address that begins with `http://`. The response is `400 invalid_request_error` with this message:

```text
issuer_url: url must use https scheme
```

This is URL validation in Workload Identity Federation (WIF), the feature that exchanges an identity provider's JWT for an Anthropic token. The prefix of the message names the failing field. Anthropic validates `issuer_url`, `jwks.discovery_base` and `jwks.url`, where JWKS means JSON Web Key Set, the provider's signing keys.

For URLs that Anthropic connects to, three constraints hold. The scheme must be `https`. The port must be `443`, either explicit or by default. The host must be a public DNS hostname for the OIDC provider that resolves to public IP addresses, and IP literals are not accepted. The developer should register an `https` hostname that meets all three.